The self-hosted Agent Proxy for Claude Code, in beta since December 18, 2026, runs inside the organization's own network, but that does not keep all data there. Anthropic warns that some session data from Claude Code still reaches Anthropic, including request details that can contain cookies or API keys.